**Q: A colleague mentioned there's something for Voyado in the Claude marketplace. What is it, and what is it for?**

It is a plugin called Voyado Customer Engagement. The Claude marketplace listing sums up its purpose in one line: "Access, analyze and build with your Voyado Customer Engagement data." Those three verbs cover getting at the data, examining it, and producing something from it. The listing expands on them by saying that users can ask questions about their Voyado Customer Engagement data, analyze performance, and build dashboards, summaries and briefs. The plugin's marketplace page has an "Add to Claude" link and names three tools: FindDataTool, RunDataTool and SuggestImprovementTool.